**Using one custom classifier in many repositories**

A custom classifier, one you define for Claude Approvals policy conditions to read, can serve several repositories from a single copy. That copy belongs in the config repository, the one holding the organization policy, under `.claude/classifiers/<name>/`, and it has to be merged before other repositories rely on it. Retiring it runs in reverse: clear out every mention, then delete the folder, since Approvals refuses a policy file that references a deleted shared classifier. The mention in another repository's policy file takes the form `org/<name>`.